Developers who want to build an agent that shops for a customer, or one that acts for a store, can begin with a working reference and do not have to begin from nothing. That starting point for shopping and merchant agents built with Claude is the commerce agents blueprint, which Anthropic announced on Sep 2, 2026. The changelog entry for the announcement lists the department as Engineering and the account type as API.